A language-learning app has a Python grading worker and a TypeScript web server, both calling Claude on Amazon Bedrock. A homemade helper reads key files and feeds the values to each one, and the developer wants to delete it.

The `AnthropicBedrock` clients in both SDKs accept credentials in two ways. One is to pass keys explicitly: `aws_access_key` and `aws_secret_key` in Python, `awsAccessKey` and `awsSecretKey` in TypeScript. The other is to omit them and rely on the default AWS credential providers, such as `~/.aws/credentials` or the `AWS_ACCESS_KEY_ID` and `AWS_SECRET_ACCESS_KEY` environment variables. That second route replaces the helper:

```python
from anthropic import AnthropicBedrock

client = AnthropicBedrock(aws_region="us-west-2")
```

Temporary credentials add a session token. In Python its parameter is `aws_session_token`, and in TypeScript it is `awsSessionToken`.